A computer science student is starting a new C++ source file that will save Zoom meetings to disk on Windows, and he wants to know what to include at the top. The local recording guide in the partner-built Zoom plugin (anthropics/knowledge-work-plugins) lists three required headers from the Zoom Meeting SDK:

```cpp
#include <meeting_service_interface.h>
#include <meeting_service_components/meeting_recording_interface.h>
#include <meeting_service_components/meeting_participants_ctrl_interface.h>
```

The second and third paths sit inside the `meeting_service_components` folder, while the first has no folder prefix. The participants header can look unrelated to recording, but the guide's setup code also fetches an `IMeetingParticipantsController` with `GetMeetingParticipantsController()` and notes that this controller is needed for permission checks.